`memory_20250818` is the tool type identifier for Claude's memory tool. The tool enables cross-conversation learning, which means that knowledge gained in one conversation can be used in a later one. With the tool enabled, a supported model such as Claude Sonnet 4.6 can write down what it learns and keep it for future reference. A useful comparison is a notebook: Claude takes notes in it while working and refers back to those notes afterward, much as a person would.